**Q: When my Managed Agents agent is waiting for approval on a tool call, can I attach a note to my answer?**

You can when you deny the call. In Managed Agents sessions (beta, Claude API), a `user.tool_confirmation` event approves or denies a pending tool execution through `result`, which is `"allow"` or `"deny"`. The optional `deny_message` string gives context for a denial, has a maximum length of 10000, and is only allowed when `result` is `"deny"`. An approval can't carry one.

The relevant fields of a denial look like this:

```json
{
  "type": "user.tool_confirmation",
  "tool_use_id": "<id of the tool use event>",
  "result": "deny",
  "deny_message": "Use the staging directory instead."
}
```